When HIPAA coverage is a requirement, the step to check in a Claude integration is the one that stores a file with Anthropic and reuses it by `file_id`. That step does not qualify. Uploads of this kind go to the `/v1/files` endpoint, whose data handling status for HIPAA reads "Not eligible". The endpoint is the Files API on Claude Platform, which is also not eligible for zero data retention.